**Q: Our Lead just escalated a deadlocked issue from our MCP working group. Who handles it, and how long until we hear back? One side works at the same company as a Core Maintainer, which worries me a bit.**

When a Lead of a Model Context Protocol (MCP) group escalates, the Core Maintainer group designates one of its members to resolve the issue and report back to the group. That person should not share organizational affiliation with the parties involved, which addresses your concern.

The designated Core Maintainer does one of three things: provides binding guidance, requests more information, or recommends that the full Core Maintainer group deliberate. An escalation should receive an initial response within 5 business days. That timeframe covers the first response.